An online furniture shop wants to rewrite its whole catalogue of product descriptions with Claude Fable 5.1. The developer estimates 20 million tokens going in and 4 million coming out, and her current script calls the model one product at a time even though no shopper is waiting on the result.

At base prices, Claude Fable 5.1 charges $10 per million input tokens and $50 per million output tokens. Her job would cost $200 for input and $200 for output, or $400 in total. The Batch API fits bulk work like this because it takes 50% off both input and output. For Claude Fable 5.1 that works out to $5 and $25 per million tokens, so submitting the same catalogue rewrite as batch requests brings the bill to $200.